**Q: What factors does the employment-legal memo use to judge a witness's credibility?**

The internal-investigation skill in Anthropic's employment-legal plugin assesses each determinative witness, meaning one whose credibility decides the finding on an issue, on four factors. Internal consistency is marked consistent or inconsistent, with specifics. Corroboration notes what documentary or other evidence supports or undermines the account. Motive covers any reason to credit or discount it. Demeanor holds the attorney's observations if interviews were in person, and it is left blank if not applicable or not observed. Each witness's write-up ends in an assessment of Credit, Do not credit or Partially credit, together with its basis.